The math-olympiad skill in Anthropic's anthropics/claude-plugins-official repository gives Claude a specific routine for short proofs. Claude extracts the general lemma, meaning the general statement that the short argument relies on, and tries 2×2 counterexamples against it. If the general form turns out to be false, Claude must find what is special about the particular instance in the problem. The rule is the third of the skill's "five things that change outcomes".